**No federation token? Other ways into the tunnel's workspace**

Landing in the workspace where the tunnel was created is the requirement for any Messages API call that uses an MCP tunnel, Claude Platform's research preview link to private Model Context Protocol (MCP) servers. Federation isn't the only route there. Signing in with the CLI for that workspace gives an accepted token, and a Developer API key scoped to the workspace works too. If your Developer API key is scoped to the whole organization, name the workspace in a header: `anthropic-workspace-id`.